Making sure that only your organization's agents can obtain tokens falls to the authorization server itself when it is connected to Claude Tag's federated agent access, and the console won't test a token endpoint for you. The strict approach is to accept just your own agents' full subjects. The least the server can do is confirm that every incoming token's subject begins with the organization's **Subject prefix**. This verification is the subject check.